**Q: User needs a fresh link for an MCP consent request. Bedrock Managed Agents. How?**

Answer the `agent.mcp_elicitation` event (the MCP server's request for a person to act) with a `user.mcp_elicitation_response` whose response type is `accept`. In the beta Managed Agents API on Amazon Bedrock, needing a new link is one of the cases `accept` covers.

A new link isn't guaranteed: one comes only if the MCP server asks again, with a new `agent.mcp_elicitation`. After `accept`, the service makes the tool call again with the same input, so a change the first call already made can happen twice. If the tool has been removed or disabled, or its `mcp_servers` entry has changed, the call isn't made and ends with an error result.